An oral history archive feeds about 600k tokens of interview transcripts to Claude Sonnet 4 in a single request, using the beta header `context-1m-2025-08-07`. Its developer needs to know whether that header could be left alone.

It could not. On March 30, 2026, Anthropic announced that the 1M token context window beta for Claude Sonnet 4.5 and Claude Sonnet 4 would retire on April 30, 2026. After that date, the header would have no effect on those two models, and any request over the standard 200k-token context window would return an error. A 600k-token request to Claude Sonnet 4 fell on the wrong side of that line.

The way to keep a 1M token window was to migrate to Claude Sonnet 4.6 or Claude Opus 4.6. Both supported the full window at standard pricing with no beta header, so the archive could change models and drop the header.